**A setup check that should run until it passes, then stop**

Amara writes a skill for her data team, and it checks the database tooling before Claude Code's first shell command. Her workaround is a marker file that the script looks for so it can skip later runs.

Claude Code hooks, handlers that run automatically on events, have a field for this. With `once` set to `true`, Claude Code can remove the hook after a successful run. The field is honored only in skill frontmatter, so it has no effect in a settings file. On a tool event, the hook should match one tool's name, such as `Bash`.

An unsuccessful check is repeated. After a synchronous run fails, times out, or exits with code 2, the hook runs again on the next matching event. On v2.1.359 or later, a `command` hook also runs again after a JSON block or deny decision.